Oluwaseun wrote a trimming routine that drops the oldest messages when his operations agent runs out of room. He knows the loaded runbook instructions have to survive it, but the routine treats every message alike.

For Agent Skills content, meaning the `SKILL.md` instructions delivered when a skill is activated, there are two common ways to protect it from context compaction:

1. Flag skill tool outputs as protected, so the pruning algorithm skips them.
2. Use structured tags to identify skill content and preserve it during compaction.

The second approach builds on a dedicated activation tool that wraps its result in identifying tags:

```xml
<skill_content name="pdf-processing">
[SKILL.md body]
</skill_content>
```

His activation tool already emits `<skill_content>`, so he makes the routine keep those blocks. Pruned skill instructions degrade the agent's performance without any visible error.